**Q: Why did Gamma look at Claude in the first place, and which model did it try?**

Two things initially drew Gamma's team to Claude, according to Anthropic's customer story: its state-of-the-art performance and its cost-effective price. Cost had become a concern for the AI presentation company as its viral growth continued to scale after the March 2023 launch. Gamma decided to run an A/B test, a side-by-side comparison of two versions, and it put Claude 3 Haiku up against the large language model solution it was already using. The team had Claude running after a quick implementation.